`tool_info` accompanies each `tool_use` block in an Inference hooks tool call frame (Claude Enterprise only) and reports who runs or provides the tool. It says nothing about what the tool can reach. Its possible fields:

- `type`: every tool
- `tool_type`: every platform tool, some client tools
- `toolset_name`: some tools
- `origin`: some third-party tools
- `verified_origin`: every tool with `origin`

A field that's unknown or doesn't apply is omitted, never `null`, so `{"type": "client"}` is a complete object.